**Where the complete message is after streaming a thread turn**

After you stream a turn with the SDK helper for Claude API message threads (beta; later requests carry only the new messages), the complete response sits on one of two objects, depending on the language. Three SDKs put it on the stream: Ruby reads `stream.accumulated_message`, TypeScript calls `stream.finalMessage()`, and Python calls `stream.get_final_message()`. Four put it on the thread helper: C# has the property `thread.LastMessage`, while Go uses `thread.LastMessage()`, Java uses `thread.lastMessage()`, and PHP uses `$thread->lastMessage()`.